# Briefing: what Canopy must retain, record and restore

Canopy is the JIRA-like project management app specified in `prompts/canopy/BUILD_PLAN.md`, part of the archived repository anthropics/riv2025-long-horizon-coding-agent-demo. Four of the plan's integration scenarios set requirements for information that must remain available after the moment it was entered.

**Backups (scenario 11).** Two exports are required. "Export Project Data", found in Project Settings, downloads a JSON file. "Export All Data", under Settings > Data Management, downloads a complete backup. The Import function has to bring exported data back correctly. Clear All Data asks for confirmation and resets the app to a fresh state, and the scenario ends by importing the backup to restore it.

**Preferences (scenario 12).** The move from Light to Dark theme takes effect in the UI at once. Theme, default project and collapsed sidebar state are each checked again after a page refresh. A changed date format must apply to the dates shown on issues.

**Issue history (scenario 8).** Creation, status changes and assignee changes are all logged in an issue's Activity tab. Comments appear with a timestamp and render markdown, and an edited comment displays an "edited" indicator.

**Saved filters (scenario 5).** Alongside Cmd+K global search on partial summaries and a quick filter in the Backlog, Canopy needs an advanced filter that takes queries such as:

```
priority = High AND labels = "urgent"
```

A query can be saved under a name ("High Priority Urgent" in the test) and accessed later from the sidebar or a dropdown.